Monitoring over time, for both API rate limit usage and caching rates, was what developers on the Claude Platform gained on September 5, 2025. Someone who wanted to compare this usage before and after a traffic change could open the Console and go to the Usage page at `console.anthropic.com/settings/usage`. The feature that Anthropic added there that day was called rate limit charts.